The beta `MessageCreateParams` class, in the package `com.anthropic.models.beta.messages`, holds the builder on which the Anthropic Java SDK offers `addTool(Class<T>)`. Passing a tool-defining class such as `GetWeather`, whose fields are the tool's parameters, adds that tool to the request. The built parameters go to `client.beta().messages().create(...)`, and the call returns a `BetaMessage`.

```java
import com.anthropic.client.AnthropicClient;
import com.anthropic.client.okhttp.AnthropicOkHttpClient;
import com.anthropic.models.beta.messages.*;
import com.anthropic.models.messages.Model;

static class GetWeather {
    public String location;
}

AnthropicClient client = AnthropicOkHttpClient.fromEnv();

MessageCreateParams.Builder createParamsBuilder = MessageCreateParams.builder()
    .model(Model.CLAUDE_OPUS_5_6)
    .maxTokens(2048)
    .addTool(GetWeather.class)
    .addUserMessage("What's the temperature in New York?");

BetaMessage response = client.beta().messages().create(createParamsBuilder.build());
```